Unsure whether her instructions ever arrive, Nadia reopens the browser and hunts through her session list after each message she sends from the terminal. She is a research software engineer at a materials lab whose Claude Code cloud sessions run on a self-hosted environment, the public beta on Team and Enterprise plans that uses the organization's own infrastructure.

The `claude` CLI already confirms delivery. Logged in with `claude auth login`, she posts one message to the running session:

```bash
claude -p "rerun the fit with the new dataset" --cloud <session-id>
```

A successful send prints `Sent to cloud session.` together with the session ID and a view link. That line tells Nadia the follow-up was sent, the ID shows which session it went to, and the link saves her the search.